Token auth has to stay aligned when one Zoom Video SDK product ships on Android, iOS, macOS, and Unity, and a change to token claims can break just one of those platforms. The values to standardize are `sessionName`, `userName`, and role/claims. Together they make up the backend token service contract, which the Zoom plugin for Claude places first in the delivery model of its use-case guide "Native Video SDK Multi-Platform Delivery".